**Briefing for program-integrity teams: the fraud-detection skill**

*What it is.* Anthropic's GitHub repository anthropics/healthcare contains a skill named fraud-detection. It takes a Medicare or Medicaid claims corpus, screens it for fraud, waste and abuse (FWA), and returns investigation referrals that are ranked and fully cited. The intended recipients are an SIU (special investigations unit) or a program-integrity team.

*When it applies.* It is meant for requests such as running a fraud sweep, screening claims for FWA, finding billing anomalies, or generating investigation referrals over a claims dataset.

*How an engagement begins.* The first step is getting the payer's claims into `data-cache/corpus.duckdb`. The skill instructs Claude to ask "Where do your adjudicated claims live?" and then work through `LOAD-CLAIMS.md` with the user. A team that already has a `.duckdb` file with the canonical tables can have it used directly. Claude next drafts a brief covering the corpusDb path, the quarter and the line of business, and confirms the scope.

*What the findings claim.* Referrals speak of "indicators consistent with [scheme]" and do not call anything "fraud". The skill describes this as standard SIU language. A pattern match doesn't establish intent, and intent is left to a later investigative or legal determination.

*Who acts on them.* Packets are rendered for review and written to `$CLAUDE_HEALTHCARE_DATA/fraud-detection/out/`. Claude is told not to send or publish them on its own; the payer's SIU workflow decides what is done with them.